# Review of a draft note about Claude Haiku 4.5

A developer wrote this note for colleagues and asked for a review:

> "Anthropic shut off Claude Haiku 4.5 everywhere on October 15, 2026. We have to stop using it in Claude Code and move our API integration to another model right away."

**Comment 1: the date is wrong.** October 15, 2026 was the day Anthropic announced the change. The change took effect on October 29, 2026.

**Comment 2: "everywhere" overstates the scope.** What Anthropic removed was the Haiku 4.5 option in the model selector, the control for choosing which model responds, in chat, Claude Cowork, and Claude Design on the Free, Pro, and Max plans. Claude Desktop and Claude Mobile were included.

**Comment 3: Claude Code was not affected.** Haiku 4.5 is still available in Claude Code, so this removal gives no reason to stop using it there.

**Comment 4: the API was not affected either.** Claude Platform (API) still offers Haiku 4.5, and the October 29, 2026 change did not touch it.

**Suggested rewrite:**

> "On October 29, 2026, Anthropic removed Claude Haiku 4.5 from the model selector in chat, Claude Cowork, and Claude Design on Free, Pro, and Max plans, after announcing it on October 15, 2026. Claude Haiku 5.5 replaced it there. Haiku 4.5 remains available in Claude Code, on Claude Platform (API), and on Team and Enterprise plans."